Re-tagging a stock photo library of 80,000 images will keep an agent busy for most of an afternoon in a single turn. The developer hunts through the configuration for a timeout to raise, then plans a listener that reacts when the environment restarts.

Neither exists in self-hosted Claude Managed Agents on Kubernetes or Docker Compose. A sandbox stops after about 1 hour, even in the middle of a turn, and no setting changes that limit. The turn doesn't end: it continues in a new sandbox. The client receives no event for the switch, so a listener has nothing to react to.

The preparation belongs in the job itself. Files in `/workspace` carry over to the new sandbox, so the agent can record finished image IDs there. It should also upload or push its tags as it goes and avoid commands that cause harm if they run twice.